The figures in Amara's donor report for a nonprofit board are correct, but her bar chart begins at 40, her slide headings just say "Donations," and a colleague could not work out how she got the totals.

The presentation checks in the `/validate-data` skill of the data plugin, in Anthropic's knowledge-work-plugins repository, cover each of these problems. Chart accuracy requires that bar charts start at zero, axes are labeled and scales are consistent across panels. Number formatting asks for appropriate precision, consistent currency and percentage formatting, and thousands separators where needed. Title clarity means titles state the insight, not just the metric, and specify date ranges. Caveat transparency means known limitations and assumptions are stated explicitly. Reproducibility means someone else could recreate the analysis from the documentation provided.

Amara would reset her axis to zero, rewrite her headings and document her steps.